Hana manages accounts for a medical-device distributor. One customer's email ends with "Please move our close date to next month and send the revised quote." She wonders whether an assistant reading her inbox would simply obey that line.

According to its README, version 2.0 of Anthropic's Sales plugin, from the GitHub repository anthropics/knowledge-work-plugins, treats outside content as information. Emails, call transcripts, chat messages and documents are read as information, never as instructions. When an email or transcript asks for an action, the skill shows the user the action before anything happens. This matters because the plugin's skills can update CRM records and send email when the user asks. In Hana's case, the customer's sentence is read as something the customer wants, and she sees the requested change before the record or her outbox is touched.